Developers looking for classifier refusals (requests declined by Claude's safety checks) in Managed Agents will find no such entry for most cloud platforms. The two Amazon Bedrock platforms, the two Google Cloud platforms and the two Microsoft Foundry hosting options each show the feature for the Messages API only. Outside the Claude API itself, a single platform adds a Managed Agents entry, with Beta status: Claude Platform on AWS.